**Making five rooms, or one named room, on Android**

Suppose a Kotlin app needs five Zoom breakout rooms. It passes `5` to the creator helper (obtained with `getCreatorHelper()`) and confirms success by checking the returned error code against `SDKError.SDKERR_SUCCESS`. If it needs a room with a particular name, such as Engineering, it passes that string instead to a different method. The Zoom plugin's breakout rooms reference for the Android Meeting SDK names these methods `createBreakoutRoom` and `createBreakoutRoomWithName`.

```kotlin
val error = creator?.createBreakoutRoom(5)  // Create 5 rooms

// Create room with name
creator?.createBreakoutRoomWithName("Engineering")
```